**`credential_host_restricted` with a `match.hosts` message**

Despite its name, `credential_host_restricted` also answers domain entry requests in the Claude Tag API (beta, Claude Enterprise organizations only). In that case the status is `400` and the message is:

```text
match.hosts: a network rule of the organization that this API cannot change blocks requests to a host
```

The request tried to allow a host that the organization blocks with an entry that the API can't change. A read-only entry is one example, and an entry in a Bundle that the API can't change is another.